**To get the second batch of skills from the Claude API, I send `page=2`, right?**

Not quite. On the beta List Skills endpoint (`GET /v1/skills`), `page` is a string token, not a page number that you count yourself. Each response includes a `next_page` field. Take that value and send it as the `page` query parameter on the following request.

Here `NEXT_PAGE` is a shell variable holding the previous response's `next_page` value:

```bash
curl "https://api.anthropic.com/v1/skills?page=$NEXT_PAGE" \
    -H 'anthropic-version: 2026-10-21' \
    -H "Authorization: Bearer $ANTHROPIC_API_KEY"
```

Repeat with each new token. Stop when `next_page` comes back as `null`, which signals that no more results are available.